**Private plugins for staff who don't use Git**

The marketing staff at Samira's company have never set up Git, yet the company's plugins live in a private GitLab repository. She already has a small program that prints an access token.

That program fits the `credentialHelper` field of an `allowedPluginMarketplaces` entry in Claude Desktop on 3P, the third-party deployment. The field names an executable that prints the token to send.

```json
{
  "source": "git",
  "url": "https://gitlab.example.com/ops/plugins.git",
  "credentialKind": "credentialHelper",
  "credentialHelper": "/usr/local/bin/plugin-token"
}
```

The token is sent as the Git password for the user `x-access-token`, which GitHub, GitLab and Azure DevOps accept. When `source` is `url`, it is sent as `Authorization: Bearer`. A value delivered by a bootstrap server applies only after the user approves it, unless machine-scoped device management set that server's address; `trustBootstrapDelivery` overrides that default.